**`slack_parent_channel` under `sources.enabled` and `sources.environment_id`**

`sources.enabled.slack_parent_channel` and `sources.environment_id.slack_parent_channel` are nested blocks of `anthropic_beta_claude_tag_slack_workspace`, the Anthropic Terraform provider's resource for a Slack workspace the organization has connected. The `sources` schema tells which settings level a value such as `enabled` or `environment_id` comes from, and `slack_parent_channel` is one such level. Each of the two blocks exposes a read-only string, `slack_channel_id`, which holds the parent channel's identifier and starts with `slch_`.

```text
sources.enabled.slack_parent_channel.slack_channel_id
sources.environment_id.slack_parent_channel.slack_channel_id
```